**Q: Could the agent look things up online during Anthropic's Terminal-Bench 3 runs? I assumed it had a normal connection.**

It had no general internet access. Terminal-Bench 3 is a public terminal-agent benchmark of 74 tasks, and Anthropic ran it on Claude Managed Agents on August 27 to 28, 2026. Containers could reach an internal package mirror, a short list of download sites that included GitHub and the Python Package Index, and a few sites specific to certain tasks. Eight tasks had no network at all.

The tools were also nonstandard. A custom shell tool and a custom file editor tool, both run by the evaluation harness in each task's own container, replaced the platform's built-in tools.